Long-form pages should show their primary call to action a second time, at the bottom. Calls to action can also appear in the middle of the text, in-line, provided they are relevant to the surrounding context; a spot where a related guide is mentioned is the example given. Both points are part of the placement advice in the content-creation skill, one of the skills in Anthropic's marketing plugin.